**Choosing a `/plugin install` form in a Claude Code session**

The `/plugin` command belongs to interactive Claude Code terminal sessions. Typed alone, or as `/plugins` or `/marketplace`, it shows the plugin panel at its **Discover** tab. A `claude -p` run does not have it, and Claude Code answers that `/plugin` isn't available in this environment.

Wherever a command takes a `<plugin>`, either the bare `name` or the qualified `name@marketplace` is valid. A marketplace is a source that plugins are installed from. Pick the install form (`i` is short for `install`) by what you already know:

| What you have | What to type | Result |
| :- | :- | :- |
| Nothing yet | `/plugin install` | The **Discover** tab opens |
| A plugin name | `/plugin install <name>` | That plugin's details open in **Discover** |
| The name and its marketplace | `/plugin install name@marketplace` | Installs at user scope, on v2.1.339 or later |
| A git repository | `/plugin install <git address>` | Installs the repository's plugin at user scope when you type the command, on v2.1.337 or later |
| A marketplace you may not have added | `/plugin install <plugin> --marketplace <source>` | Adds the marketplace if missing, then installs the plugin or opens its details, on v2.1.275 or later |

Two exceptions apply to the git form. A repository holding several plugins produces a list of their names and not an install. A path passed in place of a git address yields `Marketplace "<name>" not found`.

Some subcommands, `update` among them, are not part of `/plugin`; run those as `claude plugin` from your shell. To see which subcommands the session offers, `/plugin help` prints them inline on Claude Code v2.1.337 or later.